**From an empty project to a name Claude can accept**

The end product of the Google Cloud work is one string, the key's full resource name, handed to the person who will add the key in Claude. Reaching it takes three earlier moves: settling on a key ring (new or reused), making a key labeled with the Anthropic organization ID, and letting Anthropic's service account use that key. Browser users do this in the Google Cloud console, and terminal users run gcloud. Together these moves form the Google Cloud KMS portion of customer-managed encryption keys (CMEK) setup.